**How many requests a Resumable Messages turn takes**

Resumable Messages, the Claude API beta that continues a paused assistant turn, does not always finish in a single follow-up. A resuming request, which is one that sends back a resumption token, can pause just as the first request did. Turns whose output is large compared to `max_tokens` or to the server timeout can therefore take several resuming requests, each of them sending the token from the most recent pause.